**Q: I've had Zoom RTMS video running for a while and just switched to `VIDEO_SINGLE_INDIVIDUAL_STREAM`. Now no frames arrive. What extra steps does that mode need?**

Individual video mode needs a participant subscription. The RTMS troubleshooting guide in the partner-built Zoom Plugin for Claude says an app using `VIDEO_SINGLE_INDIVIDUAL_STREAM` must also do two things:

- Subscribe to the `PARTICIPANT_VIDEO_ON` / `PARTICIPANT_VIDEO_OFF` events, which tell you whose camera is currently available.
- Send `VIDEO_SUBSCRIPTION_REQ` with a live `user_id` to choose the participant.

A new request replaces the previous participant stream. Sending `VIDEO_SUBSCRIPTION_REQ` for a second person switches the stream to that person instead of adding another one.